**Q: Single-site Web Fetch block for Code sessions only, with the Claude tab untouched. What's the syntax?**

In Claude Desktop on third-party (3P), write the `disabledBuiltinTools` entry as an object whose `surfaces` names Code, and keep one plain name in the list:

```json
[{ "tool": "WebFetch(domain:example.com)", "surfaces": ["code"] }, "mcp__none__none"]
```

Objects require Claude Desktop 19.9903.0 or later. The plain name matters because an earlier version turns off every built-in tool when all entries are objects, and `mcp__none__none` matches no tool.

Don't use this object with a Claude apps gateway. The gateway doesn't start with such an object in its configuration.